**Where does `GITLAB_OIDC_TOKEN` come from in the Claude Code Bedrock job? Do I generate it and save it as a variable?**

GitLab creates it for you. In the Amazon Bedrock job for Claude Code GitLab CI/CD (beta), GitLab mints the job's OIDC token from the `id_tokens:` block and exposes it as `GITLAB_OIDC_TOKEN`:

```yaml
id_tokens:
  GITLAB_OIDC_TOKEN:
    aud: https://gitlab.example.com
```

The value you need to adjust is `aud`, the audience. Set it to the audience value that you configured on the IAM OIDC identity provider in AWS, for example your GitLab instance URL. The job later exchanges this token for temporary AWS credentials with `aws sts assume-role-with-web-identity`.